Zoom Rivet modules can be combined in one app, and the Zoom plugin's rivet-sdk skill offers two example pairings for the module-selection step of its lifecycle:

```text
ChatbotClient + TeamChatClient
UsersS2SAuthClient + MeetingsS2SAuthClient
```

The first pairing serves a bot plus channel lookup. The second serves admin automation. Each name is a Rivet module client, which wraps auth and token orchestration, webhook event dispatch and typed REST endpoint wrappers.